`contentBlock.toolUse()` and `contentBlock.text()` pick blocks of one kind out of a `BetaMessage`, the beta response type in the Anthropic Java SDK. Streaming over `response.content()` and applying `flatMap` with `toolUse().stream()` yields Claude's tool calls. The same pattern with `text().stream()` yields the text blocks, and `textBlock.text()` returns the text of each one.

```java
response.content().stream()
    .flatMap(contentBlock -> contentBlock.toolUse().stream())
    .forEach(toolUseBlock -> IO.println(toolUseBlock.name()));

response.content().stream()
    .flatMap(contentBlock -> contentBlock.text().stream())
    .forEach(textBlock -> IO.println(textBlock.text()));
```

`IO.println` is JDK 25 style; earlier versions use `System.out.println`.